A bike-share operator's agent uses three kinds of tools: built-in ones, an MCP server, and a custom function that locks docking stations. The developer's Python loop runs that function for every tool event, which is too broad.

In a Claude Managed Agents session created with `async_tools={"type": "enabled"}`, the client acts on each call as its event arrives and branches on `evaluated_permission`. The value `ask` starts a confirmation thread for any of the three event types. The value `allow` starts a thread only for a custom tool, which is the client's own code. Nothing runs on `deny`, and a custom call with any other value raises an error. Here `confirm` and `run` are the developer's approval and tool functions.

```python
if event.type in ("agent.tool_use", "agent.mcp_tool_use", "agent.custom_tool_use"):
    is_custom = event.type == "agent.custom_tool_use"
    if event.evaluated_permission == "ask":
        threading.Thread(target=confirm, args=(event,), daemon=True).start()
    elif event.evaluated_permission == "allow" and is_custom:
        threading.Thread(target=run, args=(event,)).start()
    elif is_custom and event.evaluated_permission != "deny":
        raise RuntimeError(f"Not running {event.id}: its permission is {event.evaluated_permission}")
```